**Hosts and routing for cURL callers of Claude on Agent Platform**

An SDK client for Claude Models on Google Cloud (Google managed) selects its endpoint type from the region value given at creation. A cURL request has no client, so the choice appears in the URL: the endpoint type determines both the host and the `locations` segment. Three types exist.

The *global* endpoint is the recommended one. Its host is `aiplatform.googleapis.com` and its region value is `"global"`. A request may land in any region that has capacity, which gives maximum availability when data residency is flexible.

A *multi-region* endpoint confines traffic to one broad geography. The value `"us"` pairs with `aiplatform.us.rep.googleapis.com` and routes to any United States region. The value `"eu"` pairs with `aiplatform.eu.rep.googleapis.com` and routes to any European Union region. This type offers residency within that geography and higher availability than one region.

A *regional* endpoint puts the region name in front of the host, following the pattern `{region}-aiplatform.googleapis.com`. For `"europe-west1"` the host is `europe-west1-aiplatform.googleapis.com`, and requests go nowhere else. It serves single-region residency and strict compliance mandates, and it carries only Claude Sonnet 4.6 and earlier models. Anything newer needs a global or multi-region host.

The URL also names the model, so `model` stays out of the cURL body. The current Claude Opus IDs are undated: `claude-opus-5-6`, `claude-opus-5-5`, `claude-opus-5`, `claude-opus-4-8`, `claude-opus-4-7` and `claude-opus-4-6`, for Opus 5.6, 5.5, 5, 4.8, 4.7 and 4.6. Calls to Claude Opus 5.6 return a 403 error unless the project has data sharing turned on or zero data retention approved for that model.